**Does turning off the auto-continue setting kill a wait that's already running?**

*Terse version: I flipped the setting off in Claude Code, but the countdown is still going.*

It depends on who started the wait. Claude Code can wait for a claude.ai usage limit to reset and then continue the task, and that wait begins either automatically or because you chose it from the `/rate-limit-options` menu. Two events end only the automatic kind: the automatic continue setting turning off, and the reset time moving more than 24 hours out. A wait you picked yourself from `/rate-limit-options` survives both and keeps counting down. A countdown still running after you turned the setting off points to a wait you selected from that menu.